At a bicycle repair shop, Yusuf books customers into service slots. He wants the shop's website to show what is already on the workshop's Zoom calendar, add new bookings, change a booking and cancel one.

Each booking is an event in the Zoom Calendar API, and five basic operations handle them. The Calendar reference in the Zoom plugin for Claude, found in the anthropics/knowledge-work-plugins repository, lists them on two paths:

```
GET    /calendars/{calId}/events              Listevent
POST   /calendars/{calId}/events              Insertevent
GET    /calendars/{calId}/events/{eventId}    Getevent
PATCH  /calendars/{calId}/events/{eventId}    Patchevent
DELETE /calendars/{calId}/events/{eventId}    Deleteevent
```

The shorter path names only the calendar, so Yusuf's site uses it to list events (`Listevent`) and to insert a new one (`Insertevent`). The longer path adds `eventId` to pick out one event, which the site can read with `Getevent`, update with `Patchevent` or delete with `Deleteevent`.